Every time a data engineer presses `Ctrl+J` out of habit while typing to Claude in VS Code, the prompt box gains an extra blank line. He keeps deleting the stray lines by hand and wants the key to stop doing that.

In the Claude Code VS Code extension, `Ctrl+J` adds a new line in the prompt box. The fix is to unbind the key in Claude Code's keybindings file, `~/.claude/keybindings.json`, by setting `"ctrl+j": null` in the `Chat` context. If he has set the `CLAUDE_CONFIG_DIR` variable, `keybindings.json` lives in that directory instead, and that is the file to edit.

After saving, he opens the Command Palette (`Cmd+Shift+P` on Mac, `Ctrl+Shift+P` on Windows or Linux) and runs **Developer: Reload Window**. Unbinding the key this way requires VS Code extension version 2.1.309 or later.